Caches can hand back stale content, and certain search tools pass over a file without warning because they mistake it for binary. Either behavior can produce a finding that cannot be true, for example that a merged fix is missing from its file. For any such result obtained via a search tool, cache or contents API, the tool deserves suspicion ahead of the system being investigated. Reading at a fixed commit SHA and repeating the search with those detection quirks excluded is the remedy in `deploy-rollout.md`, the example triage reference in Anthropic's On-Call Kit.